**What decides the contents of spans exported by the Claude API**

The contents of the spans that the Claude API exports to an organization's registered OpenTelemetry destination depend on one of two modes, `"metadata_only"` and `"content"`. Readers who need the details of each mode's span contents are directed to the OpenTelemetry export guide. This property of a telemetry destination is its content mode, and the API type that represents it is `TelemetryDestinationContentMode`.